Whether a feature still solves its core problem after a requirement is removed decides that requirement's priority in specs drafted with Anthropic's product-management plugin. The question is put as "If we cut this, does the feature still solve the core problem?", and a "no" places the item among the Must-Have requirements, labeled P0. The plugin's write-spec skill, found in the knowledge-work-plugins repository, uses this check to identify the minimum viable version of a feature.